**Questions new developers ask about current Claude models**

*How are the recommended models organized?*
They come in five families, and every model has the status Active. Fable has versions 5.2, 5.1 and 5. Mythos has the same three version numbers. Opus is the largest family, with 5.6, 5.5, 5, 4.8, 4.7 and 4.6. Sonnet has 5.6, 5.5, 5 and 4.6, and Haiku has 5.5 and 4.5.

*Does Active mean that my organization can call the model?*
Not for Mythos. Claude Mythos 5.2 (`claude-mythos-5-2`), Claude Mythos 5.1 (`claude-mythos-5-1`) and Claude Mythos 5 (`claude-mythos-5`) are Active for verified organizations only. No other current family carries that condition in its status.

*Do the Mythos models have larger token limits than the rest?*
No. Each of the three has a 1M-token context window and a 128K-token max output, which is the most it can generate in a response. Those are the figures for nearly all current models.

*Which model has different limits?*
Only Claude Haiku 4.5, at 200K context and 64K output. Every current Fable, Mythos, Opus and Sonnet model has 1M and 128K, and so does Claude Haiku 5.5.

*My project still uses Claude Sonnet 4.6 on the Claude API. Is its context window smaller than that of newer Sonnet models?*
It is the same size. Claude Sonnet 4.6 (`claude-sonnet-4-6`) is Active with 1M context and 128K max output, matching Claude Sonnet 5 (`claude-sonnet-5`), Claude Sonnet 5.5 (`claude-sonnet-5-5`) and Claude Sonnet 5.6 (`claude-sonnet-5-6`). The strings in parentheses are aliases, the identifiers to send in requests.